**IMPORTANT in `CLAUDE.md`**

Adding IMPORTANT to a line in `CLAUDE.md`, the instruction file Claude Code loads into every session, probably won't help when Claude keeps ignoring that line. There are two likely causes. The file may have grown long enough that the line gets lost among the others. Alternatively, the line may be a rule that can't have exceptions, and such a rule belongs in a hook, which Claude Code applies itself instead of leaving the decision to the model.